An overnight job that posts sales to the ledger failed silently, and nobody at the software company noticed until morning. The data center supervisor also realizes that her team takes backups but has never tried restoring one. She wants to know which day-to-day routines auditors examine.

Both problems belong to IT operations, a group of IT general controls described in the audit-support skill of Anthropic's finance plugin. IT general controls support the reliable functioning of application controls and automated processes.

The skill lists five areas. Batch job monitoring and exception handling addresses the failed overnight job. Backup and recovery procedures call for regular backups and tested restores, so backups alone leave a gap. The remaining three are system availability and performance monitoring, incident management and escalation procedures, and disaster recovery planning and testing. She compares her team's routines against each area and schedules a restore test.